To save on project sprawl, a language-learning company routes everything through one Google Cloud project: approved school clients, a client that never enrolled in the data-retention program, and the staff's own prompt experiments. The last two kinds of call get refused.

The project has Enterprise Frontier Safeguards (EFS, in beta) turned on for Claude Models on Google Cloud (Google managed). On the models that EFS covers, an EFS project refuses any request without an active user profile. A user profile is the record for one end customer, and its ID travels in the `anthropic-user-profile-id` header. It counts as active when `programs.efs.status` is `active`.

The fix is to split the traffic. The EFS project carries only requests for end customers with an active profile, while the company's own experiments and end customers without EFS move to other Google Cloud projects.